**Q: My manager wants a single before-and-after dollar figure for fallback credit. What can I show her?**

Anthropic's pricing example gives $0.625 versus $0.05, in USD. Fallback credit is a Claude Platform beta (`fallback-credit-2026-07-01`) that gives a refused request a token to redeem on a retry with another model. In the example, a request reads 100,000 tokens from Claude Opus 5.5's cache, is refused, and is retried on Claude Opus 4.8, where the prompt has the same count.

| Retry on Claude Opus 4.8 | Rate per million | Cost |
| --- | --- | --- |
| Without the token (5-minute cache writes) | $6.25 | $0.625 |
| With the token (cache reads) | $0.50 | $0.05 |

Those costs cover only the 100,000 cached tokens. Cache read prices differ by model, so another fallback model needs its own arithmetic.